Sessions in Claude Managed Agents (beta) are stateful resources. The transcript of each one persists until you delete it. As for zero data retention, abbreviated ZDR, the feature is classed as not eligible, with a single exception for self-hosted Managed Agents under Legacy ZDR. Self-hosted Managed Agents refers to running the whole service on your own infrastructure, which is more than hosting only the sandboxes where tools run.